People and systems should receive different parts of the morning digest, according to the scheduled-digest README in Anthropic's commerce-agents repository: the text is for people, while the `digest` field is for systems. Some items in that digest come with a listing record or a change record. The condition is that a tool returned the item's `ref_id` during the single agent turn that `run_morning_digest.py` runs. The README's name for this step is `enrich_digest`.